Hana, a finance manager at a logistics firm, has been asked for a balance sheet and a cash flow statement as well as the usual profit figures. Before relying on Claude, she wants to know how much guidance each of the three statements gets.

In the financial-statements skill of Anthropic's finance plugin, from the knowledge-work-plugins repository, the three are not treated alike. The step-by-step workflow walks through income statement generation. Balance sheet and cash flow statement formats are included as supporting reference material, alongside GAAP presentation requirements (ASC 220/210/230) and common period-end adjustments.

So Hana can expect the guided workflow when she runs `/financial-statements` for her income statement, and reference formats to draw on for the other two. She can also use the skill to look up the GAAP presentation requirements. Qualified financial professionals should review every statement before use in reporting or filings.